`SearchQuerySchema` is the Zod schema for search requests in the Canopy build plan, which specifies a JIRA-like app in Anthropic's archived `riv2025-long-horizon-coding-agent-demo` repository. It takes a non-empty `q`, an optional `projectId`, a `type` of 'issues', 'projects' or 'all' (default 'all') and a `limit` from 1 to 50 (default 20). Its counterpart, `SearchResultSchema`, returns `issues` and `projects` arrays that each default to empty, along with a `total`.

```typescript
export const SearchQuerySchema = z.object({
  q: z.string().min(1),
  projectId: z.string().uuid().optional(),
  type: z.enum(['issues', 'projects', 'all']).default('all'),
  limit: z.number().int().min(1).max(50).default(20),
});
```